**Questions and answers on the last stage of `/claude-api build-eval`**

`/claude-api build-eval` is the claude-api skill's workflow for building an eval of a Claude-powered application. The eval consists of a set of input examples, a runner that sends each input through the app, and a grader for the outputs.

*What do I receive when the handover wraps up?*
You get a summary of where each artifact of the eval lives and what the baseline score was.

*I have a baseline score. What do I run next?*
That depends on why you wanted the eval. If the aim was to hill-climb on it, continue with `/claude-api hillclimb`. Lower spend at unchanged quality is the job of `/claude-api cost-optimize`, and shorter response time at unchanged quality is the job of `/claude-api latency-optimize`. For a move to a newer model that you have not made yet, use `/claude-api migrate`.

*I started in `/claude-api latency-optimize`, and it sent me to build an eval. Why was no next workflow suggested?*
The suggestion is skipped when `hillclimb`, `cost-optimize`, `latency-optimize` or `migrate` was the entry point. In that case `build-eval` settles whether the eval gets committed and then goes back to the workflow that called it.

*Why does an eval-building workflow ask about commits at all?*
An eval is useful only if you can run it again. The next model, next quarter's traffic and the next prompt rewrite are all occasions for a rerun. The closing step, which makes the eval durable, exists so that the eval is still available on those occasions.